**Four mistaken assumptions about the reach of a Managed Agents budget**

Session budgets in Claude Managed Agents (beta) stop new model requests once a session's cost at public list rates reaches a set amount. Each assumption below misjudges what that cap covers.

**"Every thread gets its own allowance."** A multiagent session has one budget for all of its threads, and per-thread caps do not exist. Pricing still varies within the shared total. A thread's consumption is priced at the model that served it, and consultations with an advisor draw on the same budget at the advisor model's rates.

**"A deployment's budget limits its total bill."** A deployment starts sessions, and it copies its cap onto each one. With `"amount": "1000"` ($10), three runs each get a separate $10 ceiling, and nothing in that budget bounds their sum. Editing the deployment's budget reaches only sessions started after the edit, while running sessions keep the cap they have.

**"It is the same feature as a task budget."** Task budgets belong to the Messages API. They are advisory, expressed in tokens, and used by the model to self-regulate within one agentic loop. A session budget is a hard limit in US dollars, written in cents, and the platform does the enforcing. The Messages API has no session budgets, so task budgets are the feature to use there.

**"A capped session leaves no data behind."** The cap concerns spending, not retention. Sessions are stateful, and a transcript persists until you delete it. Managed Agents (`/v1/agents`, `/v1/sessions`, `/v1/environments`) is not eligible for zero data retention (ZDR), apart from self-hosted Managed Agents under Legacy ZDR. No Managed Agents sub-feature is eligible for HIPAA.